Before a board meeting, a youth mentoring charity's program director wants volunteer documents that sound like her organization and follow its actual rules. She wonders what to gather before opening Claude.

Claude matches volunteer infrastructure to an organization's needs and brand when it receives context about program structure and existing materials. Claude Academy lists what to provide:

- organization name, mission and program overview
- specific volunteer roles and responsibilities
- current volunteer numbers and the student or client populations served
- training requirements and background check policies
- existing branding, logos or style guides, if available
- communication preferences and organizational culture
- current background check providers

Existing files count as context too. In Claude Academy's example, the nonprofit supplies PDFs: an organizational overview, and a volunteer program handbook with role descriptions. The director can hand Claude her own equivalents and type out whatever they leave uncovered.